**Where `pending_configuration` appears in a Claude API response**

The value `pending_configuration` shows up in Anthropic's example record of an External Storage, a bucket in the organization's own cloud account. It is nested rather than top-level: `{"type": "pending_configuration"}` is the object stored under `status`. The same example gives the quoted string `"2"` for `setup_template_version` and `uprof_01SDCCSbTxrXDpWc1phhtcfK` for `user_profile_id`. All three belong to the `BetaExternalStorage` object returned by the beta Get External Storage endpoint.